**Q: In the Anthropic Terraform provider's Claude Tag Slack workspace data source, I assume `slack_workspace_id` under `sources` is Slack's `T…` workspace ID. Correct?**

It isn't. In `anthropic_beta_claude_tag_slack_workspace`, `sources` names the settings level that each value comes from. Its `slack_workspace` level, under `sources.environment_id`, `sources.guest_policy` and `sources.instructions`, holds one read-only string, `slack_workspace_id`. That string is the workspace's identifier starting with `slws_`, the same prefix as the data source's `id`.

The name is reused elsewhere with another meaning. `find_one_by.slack_workspace_id` takes Slack's identifier for a workspace, as in `slack.workspace_id`, and not the workspace's `id`. Slack's identifier is the one that starts with `T`, such as `T0123ABCD`.